**Tuning notes: choosing the model and the trigger for background compaction**

Background compaction (beta `compact-2026-09-04`) lets a Claude API conversation continue while a separate request summarizes its history. Two settings need a decision before it is turned on.

**The model.** It must be one of the supported models.

| Family | Model IDs |
| --- | --- |
| Fable | `claude-fable-5`, `claude-fable-5-1`, `claude-fable-5-2` |
| Haiku | `claude-haiku-5-5` |
| Mythos | `claude-mythos-preview`, `claude-mythos-5`, `claude-mythos-5-1`, `claude-mythos-5-2` |
| Opus | `claude-opus-4-6`, `claude-opus-4-7`, `claude-opus-4-8`, `claude-opus-5`, `claude-opus-5-5`, `claude-opus-5-6` |
| Sonnet | `claude-sonnet-4-6`, `claude-sonnet-5`, `claude-sonnet-5-5`, `claude-sonnet-5-6` |

**The trigger.** Anthropic's Python example evaluates this test after each reply, where `pending` is the compaction request still in flight, if any:

```python
conversation_tokens = response.usage.input_tokens + response.usage.output_tokens
if (
    conversation_tokens > COMPACT_AT_TOKENS
    and turn < len(QUESTIONS)
    and pending is None
):
    ...  # start the compaction request
```

The sum includes output tokens because the latest reply is sent again with the next request. The last turn never triggers. The third clause is the addition to the regular loop's size check, and it stops a new compaction from starting while one is pending.

The example sets `COMPACT_AT_TOKENS` to 2000 only so that a short conversation compacts. A real application sets it near its actual input budget. Waiting until the context window is almost full is a mistake, because turns pile onto the full history until the block is swapped in, and they need room.

Triggering also has a throughput effect. The compaction call counts against rate limits in the same way as any other request, and the application holds two open requests until it finishes.